Keeping every document and every query within an environment already covered by its security and compliance controls was the benefit one fund administrator got from building its AI platform on AWS, where it already ran. Governance and data protection were part of the design from the beginning and were not added later. The company, Alter Domus, required accurate reading of dense and varied financial documents as well as trusted infrastructure, and Anthropic's case study reports that Claude, running on Amazon Bedrock, met both requirements.